**Project tag reports and the two kinds of gap**

Reports by project tag, the labels that a Claude Enterprise organization puts on claude.ai projects, miss any period in which a project has no value for a tag key such as `cost_code`. The first gap comes before the tag is first set, since a tag counts only from that moment. The second opens when a tag is removed: usage during the absence stays untagged even after the tag is set again. Both apply when tags are managed through the beta Admin API, so tag each project before work starts in it.